Zero Data Retention (ZDR) for Claude Code on Claude for Enterprise affects access to four Covered Models: Claude Fable 5.2, Fable 5.1, Fable 5 and Claude Opus 5.6. These require data retention by default or unless eligibility is confirmed. Every other model remains available under ZDR, and Claude Opus 5.5 is one example.